# How to choose Zoom classic OAuth scopes for whiteboard import and export

The partner-built Zoom plugin for Claude, in the anthropics/knowledge-work-plugins repository, includes a reference of Zoom's classic OAuth scopes. A scope is a named permission, and the reference pairs each one with its associated APIs. Moving whiteboards in or out of Zoom touches four scope families: file, import, export and content. Each scope below has a user form and an `:admin` form.

**Bringing a whiteboard in**

1. To send a file to Zoom, look to `whiteboard_file:write` or `whiteboard_file:write:admin`, which are associated with Upload file for whiteboard import.
2. To call Create a new whiteboard by import, choose `whiteboard_import:write` for a user or `whiteboard_import:write:admin` for the account.
3. To call Get whiteboard import status, add `whiteboard_import:read` (user) or `whiteboard_import:read:admin` (account).
4. To retrieve the file again through Download Imported Whiteboard File, add `whiteboard_file:read` or `whiteboard_file:read:admin`. Upload and download are split between the write and read file scopes.

**Taking a whiteboard out**

1. Start with Create whiteboard export. It is listed under `whiteboard_export:write` for your own export data and `whiteboard_export:write:admin` for the account's.
2. Add a content scope for the remaining steps. Get whiteboard export generation status and Download whiteboard export are not under the export scopes. They belong to `whiteboard_content:read` (view and export whiteboard content) and `whiteboard_content:read:admin` (the account's whiteboard content).

Either content scope also brings three more APIs: List whiteboards sessions, List whiteboard sessions activities, and Download Whiteboards activity file. Both content scopes therefore list an identical set of five APIs.